**Code Review: automatic retry and check run messages**

Code Review received two improvements in the Claude Code 2.1.311 release (October 26, 2026). A review whose session fails to start because of a transient server fault began being retried once automatically, with its check run saying so. The check run also started stating that no further automatic review will start when the model still can't analyze a change on the automatic retry.